Four child organizations under one parent mean four separate verifier jobs, even though a single parent-organization Compliance Access Key is used. Each organization has its own Access Transparency transparency log (beta), so each job gets its own UUID and its own state file. Look the UUIDs up in the Claude Console, either in the parent's organization list or at `platform.claude.com/settings/organization` after switching to the child, and never in the Compliance API data being verified. Then start one `axt-verify` per child with matching `--org` and `--state` values.